**Getting the gateway executable for a Claude apps gateway deployment on AWS**

The `gateway` subcommand that runs Claude apps gateway ships inside the Claude Code release binary, so the AWS Terraform deployment in anthropics/claude-code lists that binary as a prerequisite. The build needed is the prebuilt linux-x64 one. Operators who want the download verified against a checksum can follow the `DIST_URL`/`DIST_SHA256` path in `setup.sh`. Once fetched, the file is named `claude` and sits one level above the Terraform directory, at `../claude`.